A workspace with no rate limit overrides on a group has no entry for that group in the default response of `/v1/organizations/workspaces/{workspace_id}/rate_limits`, so the group's `rate_limit_id` isn't there to copy. Anyone about to set limits on such a group through Claude's Rate Limits API, part of the Admin API, can ask the same endpoint for the wider listing of groups whose limits can be set, and read the ID from the matching entry. Adding the query parameter `include_inherited=true` produces that listing.